# Decision Guide: Should Your MCP Server Ship a Prompt for This Task?

Authors of a Model Context Protocol (MCP) server can include prompts, which are prepared instructions that clients request from the server. Three questions help decide whether a task deserves one.

**Can you improve on what a user would type?** Users are able to do these tasks unaided. A request such as "convert report.pdf to markdown" gives decent results. The case for a prompt is that a specialized version, engineered and thoroughly tested by you, will probably produce much better output.

**Does it belong on this server?** A prompt should be relevant to the overall purpose of its server, as well as high quality and well tested. The Claude Academy example server manages documents, so a formatting prompt is a natural fit. Its prompt named `format` acts as a command: a user types `/format doc_id` to have any document rewritten in markdown syntax.

**Which benefit do you need?**

| Your concern | Benefit of an MCP prompt |
|---|---|
| Users should not meet untested wording | Quality control: you test and refine the prompt before users see it |
| Results vary with each user's phrasing | Consistency: users get reliable results every time |
| The task depends on your server's subject area | Specialization: the prompt is tailored to that domain |
| Several clients need the same instructions | Reusability: multiple clients use one well-crafted prompt |

A task that matches the server's purpose and gains from one or more of these benefits is a good candidate, provided that you test the prompt before releasing it.